# Who Can Sponsor an MCP Nomination? A Decision Guide

The Model Context Protocol (MCP) contributor ladder, defined in SEP-2148 (created 2026-01-15, status Final), has separate nomination checklists for three roles. A sponsor is a person who backs the nominee, and the sponsor rule differs by role.

| Role sought | Sponsor rule | Sign-off on the checklist |
| - | - | - |
| Member | Sponsors from 2 or more different organizations | Sponsors attest to community values and sustained engagement |
| Maintainer | A Maintainer or Core Maintainer | Core Maintainers approve |
| Community Moderator | A Core Maintainer or Lead Maintainer | Sponsor attests to discretion and fairness in sensitive situations |

**Seeking Member status?** Check the sponsors' organizations first. If all of them come from the same one, the nomination falls short. SEP-2148 wants recognition to extend past a contributor's own employer, wants diverse viewpoints in advancement decisions, and wants to keep any organization from capturing the contributor base. The checklist also asks for GitHub handles of nominee and sponsors, months of participation, and links to merged PRs, issues filed or triaged, and discussions.

**Seeking Maintainer status?** Name a specific area as the scope of the nomination. An existing Maintainer can sponsor, but approval rests with Core Maintainers.

**Seeking to moderate?** Community Moderators enforce the Code of Conduct in community channels. A Maintainer who is neither a Core Maintainer nor a Lead Maintainer cannot serve as sponsor. The nominee needs Member status, links that show good judgment and composure in community interactions, and confirmed understanding of the MCP Code of Conduct and community guidelines.